**Your own proxy in front of Microsoft Foundry: pass requests unchanged**

A proxy that an organization places between Claude Desktop on 3P and Microsoft Foundry should pass each request through unchanged. In Claude Desktop 19.39161.1 or later, Claude tab sessions in Manual mode send requests that ask the inference provider to review Claude's shell commands. If the proxy refuses requests that ask for this review, turns in the Claude tab can fail.